**Two IDs to proofread in an AWS key policy**

Two workspaces, staging and production, share one AWS KMS key at a company that builds an event-ticketing assistant. The developer wrote the key policy by hand, and the key check in the Claude Console now reports **Connection failed**.

For customer-managed encryption keys (CMEK) on AWS KMS, two conditions in the key policy deserve a close read:

- **`org_uuid`** must list the Anthropic organization ID. The required form is the bare UUID, so a value that still begins with `org_` is wrong.
- **`compartment_uuid`**, where the policy has such a condition, must list the compartment ID of each workspace the key is attached to. Listing staging's compartment ID and forgetting production's leaves a workspace missing from the policy.

Either mistake makes verification fail. After correcting the policy, he can click **Verify** again.